Kwame works on a large monorepo in Claude Code with a 1M-context model. He runs `/context` and is puzzled: it says he is past 200k tokens, yet his messages are still getting answers.

```text
Context is 94k tokens past the 200k-token compaction window — run /compact to reduce usage.
```

Nothing is broken. This wording appears when the limit he crossed is a compaction window, such as the 200K boundary on 1M-context models, and not the model's context window itself. A compaction window can sit below the model's context window, which is why requests past it can still succeed. He can tell the two cases apart by the text: a conversation that has outgrown the model's actual window gets a warning beginning `Context exceeds`, while this one mentions the compaction window by name.